**Q: Some tests in anthropic-sdk-rust with "tripwire" in the name never seem to run on my pull request. What's going on, and when should I run them?**

They are marked `#[ignore]` on purpose. In the Anthropic SDK for Rust repository, a tripwire is a test that checks a hand-written list of generated variants, fields or enum values. One that a change of the API can set off is ignored, so that it doesn't fail a pull request or a branch with an early version of the API. Its name or module contains `tripwire`.

This script runs them:

```
./scripts/tripwires
```

CI runs it on `synced/published` only, so the repository's CLAUDE.md tells contributors to run it themselves when they change a list.